During a code review, Dmitri stops at an odd string in a colleague's Python program for the Messages API:

```python
TOOLS = [{"type": "code_execution_20260120", "name": "code_execution"}]
```

He wonders whether the eight digits are the day his colleague wrote the line, and whether he should replace them with today's date before merging.

He should not make up a date. The entry adds code execution, the tool that lets Claude run the Python it writes in a container on Anthropic's side, and the date at the end of its `type` value is the tool's version. `code_execution_20260120` therefore names one specific version. Anthropic's Tool reference lists the current versions, so when Dmitri wants to check the string or change it, he opens that reference and copies the `type` value from there.